For maintainers of a Model Context Protocol (MCP) SDK whose built-in resource handling reported a missing resource with `-32002`, `-32603` or `0`, the accepted target value is `-32602` (Invalid Params). Switching SDKs to that code is the first of three migration steps laid out in SEP-2164, "Standardize Resource Not Found Error Code", created 2026-01-28. Because the SEP is Final and kept as a historical record, maintainers should confirm requirements against the current MCP specification.